**Editing instructions while echoing back a limited pool's ID**

A client that reads a Slack channel's stored settings, edits the instructions and sends the environment back as it was doesn't disturb where sessions run, even if only some members may use that runner pool. The read shows the `ccpool_` ID in the ordinary way, and returning it to the level that stores it changes nothing about the environment. Assigning a pool that is open to every member is allowed too, though not as a way to move a level off what the beta Claude Tag API (Claude Enterprise organizations only) calls a restricted pool.